A developer at an online bookshop is preparing the deployment for an agent that cleans up catalog data. The environment file was copied from an older service that called Claude in Amazon Bedrock (`bedrock-mantle`), so it still carries a bearer token, and it has no region line. He wants to know what the file should contain.

Claude Managed Agents on Amazon Bedrock (beta) needs three things from the environment. Requests must be signed with the credentials of an IAM role. `AWS_REGION` must name a region in which Claude Managed Agents is available. `AWS_BEARER_TOKEN_BEDROCK` must be unset, so that the client uses his AWS credentials to sign requests:

```bash
unset AWS_BEARER_TOKEN_BEDROCK
```

The leftover token has no use here anyway, since `bedrock-mantle` bearer tokens don't work with Claude Managed Agents. The SDK client then finds the role's credentials through the default AWS credential chain.